"Update in Claude" is a message that a custom Claude for iOS widget can show after about seven days without the Claude app being opened. These are widgets that Claude builds in a chat for an iPhone or iPad, in beta on the Pro, Max, and Ultra plans. The weekly check-in applies to a widget that uses a connected app, Claude, or your location, or that gets content from a scheduled task or a chat. Such a widget can stop receiving new content, and location readings end after seven days. Its scheduled task may still run until you delete it.